**I set `networking` on my Claude Managed Agents environment, so I went looking there for tool restrictions as well. Wrong object?**

Wrong object, yes. Tool restrictions belong to the agent definition, which you send to `POST https://api.anthropic.com/v1/agents`. Under the `managed-agents-2026-04-01` beta, `name`, `model` and `tools` are top-level fields of that request body, with no wrapper around them:

```json
{
  "name": "Report Builder",
  "model": "claude-opus-5-6",
  "tools": [
    {
      "type": "agent_toolset_20260401",
      "default_config": { "enabled": true },
      "configs": [
        { "name": "web_fetch", "enabled": false },
        { "name": "web_search", "enabled": false }
      ]
    }
  ]
}
```

Create the agent first, because a session needs an agent that already exists and refers to it by ID. A session can override `model`, `system` or `tools` for that session only, using the `agent_with_overrides` form of its `agent` field.